A link to the team's Claude usage analysis worked for Wen last week and fails today. Jorge, who staffs the help desk, needs to learn whether someone took Wen off the list.

He can trace it through the Compliance API. The analysis is a Smart Report, and its sharing can be changed by an organization admin or by the delegate who ran it. A delegate is a member allowed to run reports on a limited scope. Each change appears at `GET /v1/compliance/activities` as a `claude_insights_report_sharing_updated` activity. Optional `added_account_ids` lists members granted access by that change, and optional `removed_account_ids` lists members whose access it removed. The IDs look like "user_01HX...".

```json
{
  "type": "claude_insights_report_sharing_updated",
  "report_id": "insr_01HX...",
  "attributed_view_allowed": false,
  "removed_account_ids": ["user_01HX..."]
}
```

This excerpt shows one removal. Jorge searches `removed_account_ids` for Wen's ID. Both arrays describe what a single change did.